`telemetry.log` records bound for the collector, those whose `to` is `collector`, are continued past the user tier by Claude Code's sec-default mod. This applies whoever set the collector up and whichever plugin logged the record, which reaches the exporter as the organization's tiers and the built-ins leave it. The user tier is where a person's installed plugins sit. Where sec-default is seated, a person's hook on that stream does not run, and neither does the hook of an organization's plugin left in the `user` tier.